# Troubleshooting: Claude Tag events with empty or partial details

This entry covers Activity Feed events for Claude Tag Bundles. The Claude Tag API is in beta and limited to Claude Enterprise organizations, and the feed records changes only while the Compliance API is on. In event names, a proxy profile is a Bundle, and a proxy rule is a domain entry or the hosts and paths that get a Bundle credential.

**A plugin list stops at 100.** In `ccr_agent_proxy_profile_updated`, neither `plugin_ids_added` nor `plugin_ids_removed` holds more than 100 plugins. A cut list sets `plugin_ids_incomplete` to `true`.

**The lists are short, yet `plugin_ids_incomplete` is `true`.** The flag has other causes. An entry taken out of the Bundle may not have been a valid plugin ID. The organization may also use a customer-managed encryption key, or the check for one may not have been possible, and in that case both lists can be empty.

**`plugin_ids_incomplete` has no value at all.** Such an event doesn't name the plugins that changed. Don't treat the missing value as `false`.

**A credential or rule event has empty `updated_fields`, `hosts`, or `methods`.** For an organization that uses a customer-managed encryption key, or couldn't be checked for one, these events drop the details of every change. The IDs remain, so you can still tell which credential or entry was involved.

**A removed repository has an ID but no name.** In `github_access_changes`, removals appear only by GitHub ID when the organization uses, might use, or couldn't be checked for a customer-managed encryption key. They also do so when an API request made the change and the organization's data is stored outside the US. IDs are the values to depend on in any case, because repository names in these events can be out of date.